**So my chat app streams replies from Claude Opus 5.6 in Python and glues the text deltas together for history. Now that threshold compaction is enabled, do I have to rebuild the summary block by hand too?**

You don't. Joined text deltas would omit the `compaction` block, which the Claude Messages API needs back on later requests to continue with the shortened prompt. Ask the stream for the accumulated message and store its full content as the assistant turn:

```python
with client.beta.messages.stream(
    betas=["compact-2026-01-12"],
    model="claude-opus-5-6",
    max_tokens=16000,
    messages=messages,
    context_management={"edits": [{"type": "compact_20260112"}]},
) as stream:
    for event in stream:
        ...  # display events
    message = stream.get_final_message()
    messages.append({"role": "assistant", "content": message.content})
```

The feature is in beta.